**Q: We've shipped a few SDK integrations before. Any advice on consuming the final report from a Zoom Probe SDK diagnostic so that SDK updates don't break our app?**

The Zoom plugin in Anthropic's knowledge-work-plugins repository addresses this in the notes to its Comprehensive Network Diagnostic Pattern example: "Wrap final report fields behind adapter layer for version drift." The final report is the value you get by awaiting `prober.startToDiagnose` in the Zoom Probe SDK (`@zoom/probesdk`). An adapter layer is a piece of your own code that reads the report's fields, so the rest of your application depends on the adapter instead of the raw report. Version drift means differences between SDK versions, and the adapter is the plugin's recommended guard against it.